While building a stargazing planner that picks targets for backyard telescopes, a hobbyist found two ways of making Claude reason in sample code: one gives a number, the other a word like "high". He uses Claude Opus 4.6 and can't tell which to copy.

The number belongs to extended thinking, a deprecated setting for earlier Claude models. It fixes the thinking budget with `budget_tokens` while `thinking.type` is `"enabled"`, and Claude thinks at the start of each assistant turn. The word belongs to adaptive thinking: `thinking.type` is `"adaptive"`, `output_config.effort` sets the depth, and Claude thinks when the request calls for it.

Claude Opus 4.6 accepts both, and adaptive thinking is the one to adopt. A budget shouldn't be translated into an effort level. He starts from the recommended level for his model and compares levels on his own evaluations.